A small game studio serves everything from one machine name: tokens come from `https://auth.example.com/oauth2/token`, and the data API lives at `/graphql` on the same host. The studio's admin wants Claude to call that API from Slack.

A Claude Tag authorization server connection allows this under one condition. An **Allowed API hosts** entry or wildcard can cover the token endpoint's host only when the endpoint's address has a folder of its own. Here it does: `/oauth2`.

In that case the admin lists the paths Claude may use under **Allowed API paths**, such as `/graphql`. A listed path covers everything under it. A path that overlaps the token endpoint's folder isn't allowed. Paths should have no wildcard, because `*` matches only a literal `*`, so she enters `/graphql` and not `/graphql/*`. Connecting requires an organization Owner or an admin with full Claude Tag management permission.